**Acting on controls a pointer struggles with**

Some controls are difficult to hit with a pointer, and any pixel position can go wrong when content reflows between observation and click. On pages with a usable accessibility tree, Claude's browser use tool (`browser_toolset_20260801`) avoids both problems by addressing the element itself. A supported model, `claude-haiku-5-5` for instance, moves between that style and coordinates depending on what the page exposes, and you influence it through the prompt and through what your executor sends back. The handles to prefer are element references, the tags returned by `read_page` and `find`.